### Do I need someone to "activate" our Enterprise parent org so it shows up in Claude Console?

*I wanted to make an Admin API key at the top level, but the parent isn't offered as a choice.*

There's nothing to activate; the absence is expected. A Claude Enterprise parent organization centralizes identity across all of its linked organizations and carries no workloads, so it never appears in Claude Console. What Claude Console shows you are the Claude Console organizations linked beneath that parent.

If the goal is calling the Compliance API, you have two routes. The primary owner or an organization owner can create a Compliance Access Key in claude.ai for full access. An organization admin can create a Console Admin API key in Claude Console, while the Compliance API is enabled, for Activity Feed access.